"Start simple, scale intelligently" is the first agent design best practice in Anthropic's guide "Building effective AI agents." It suggests that teams begin with single-purpose agents that do one thing well, then gradually develop them into more sophisticated systems as requirements evolve. The guide gives three reasons. Simple systems are cheaper to run because they use fewer tokens and less compute, they are easier to debug when something goes wrong, and they yield clear metrics that tie to business outcomes.